**Opening and closing an alert for a refused encryption key**

An operations team can open an alert when its key management service keeps refusing a customer-managed encryption key, then close it once the key is working again. Claude Platform's organization webhooks, in beta, received an event type for each moment on November 16, 2026. The ongoing refusal is reported as `external_key.failed`, and the return to working order is reported as `external_key.recovered`.